A developer who sees an identifier such as `claude-opus-4-8`, the Claude API ID of Claude Opus 4.8, may want to know how such IDs work, how aliases work, or how pinned snapshots behave. Anthropic treats all three topics together. The explanation is on the Claude Platform page titled "Model IDs and versioning", which can be read at https://platform.claude.com/docs/en/about-claude/models/model-ids-and-versions.